Download in Claude Slides saves a deck as a file, which you can send to someone who can't open the deck's share link. Its formats include Web page (.html), Current slide as an image (.png), PowerPoint with current fonts, and PowerPoint with basic fonts. The .png option captures the current slide, and the two PowerPoint options differ in which fonts the file uses.